Lowering a spend limit in Claude for government can stop someone mid-window: anyone whose spending already exceeds the reduced amount is blocked the next time they send a request, and stays blocked until a reset. This happens because new spend limits and a new set of allowed models apply at once to all users of an organization-created (self-managed) seat tier. Owners make these changes by opening the tier under **People > Tiers** and using its **Edit** form.